# Questions and Answers: Roles, Connectors and Organization Identity in the Beta Organization API

**How many organization roles does the Claude API's beta Organization API define?**
Nine. They are the possible values of the `BetaOrganizationRole` type:

```
"admin"
"billing"
"claude_code_user"
"developer"
"managed"
"membership_admin"
"owner"
"primary_owner"
"user"
```

The values `"owner"` and `"primary_owner"` are distinct, as are `"admin"` and `"membership_admin"`, and likewise `"user"` and `"claude_code_user"`.

**What does the `legal_attestation_required` error mean?**
It means that the connector in question cannot be enabled through this API. The error has HTTP status 400, and its details type is `BetaLegalAttestationRequiredErrorDetails`. The cause is a requirement that the organization accept legal terms when it enables a connector, something only a signed-in owner can do.

**Is accepting those terms once enough?**
No. The organization must accept the legal terms each time it enables a connector.

**How does the Connector Request get approved in that case?**
An owner enables the connector in claude.ai, and doing so approves the Connector Request.

**How can a caller find out which organization an API key belongs to?**
By calling Get Current Organization at `GET /v1/organizations/me`. The endpoint returns information about the organization associated with the API key used to authenticate.